"Is there somewhere we can run this where it's already final?" asks the tech lead of a real-estate listing assistant during planning. The assistant must act in each broker's own accounts, and the lead would move clouds to get a finished, non-preview version.

The capability in question is vaults, part of the Claude Managed Agents API. A vault stores one end user's third-party credentials so that sessions can reference them by ID.

Moving would not change the status. Managed Agents is offered on three platforms, and it is a beta for all models on each:

- Claude API
- Claude Platform on AWS
- Claude Models on Google Cloud (Anthropic managed)

The team can choose among these three for other reasons. Whichever it picks, the required beta header is `managed-agents-2026-04-01`.